**Will a host load an oversized MCP skill?**

A skill with more than 512 listed files, or with more than 16 MiB in total, might load on a host that chooses to accept bigger skills, but a server author cannot count on any conforming host doing so. Exceeding just one of the two values is enough to lose the guarantee, so servers are advised (SHOULD NOT) against publishing such a skill. At or below both values, support is mandatory for hosts. These obligations come from the limits in SEP-2640, the Model Context Protocol Skills Extension proposal created 2026-04-23 (Final).